**Q: I was told that getting schema-shaped JSON from Claude in Rust means defining a struct for every response. Is that true? Our shapes change too often.**

No struct is needed. Structured outputs, which make Claude's response follow a JSON schema, accept that schema as plain JSON. In the Claude Rust SDK, write it with the `json!` macro from `serde_json` and wrap it in `JsonOutputFormat::new(...)`. Then attach it on `MessageCreateParams::builder()` with `.output_config(OutputConfig::new().format(format))`.

```rust
let format = JsonOutputFormat::new(json!({
    "type": "object",
    "properties": {
        "title": { "type": "string" },
        "in_stock": { "type": "boolean" },
    },
    "required": ["title", "in_stock"],
    "additionalProperties": false,
}));

let params = MessageCreateParams::builder()
    .model(Model::ClaudeOpus5_6)
    .max_tokens(1024)
    .messages([MessageParam::user("Extract the listing: Blue Kettle, available now.")])
    .output_config(OutputConfig::new().format(format))
    .build();
```

Keep `additionalProperties` at `false` on every object, and strip unsupported features, which the API answers with a 400 error.